**`keys` takes the array, not the JWKS wrapper**

`keys` is the companion field of `inline` mode for a Workload Identity Federation issuer on Claude Platform:

```json
{ "type": "inline", "keys": [...] }
```

Its value is the array of JWK objects found in the identity provider's JWKS document. The wrapper object around that array does not belong there. In this mode `issuer_url` is used only for comparison with the JWT's `iss` claim. Updating `keys` is your job each time the provider rotates its signing keys, and if you skip it, all token exchanges fail signature verification.